The longest silence between real requests tells a developer whether the Claude prompt cache needs help staying warm. If calls come more often than every 5 minutes, they do the job themselves. If the app goes quiet for longer than an entry's lifetime (TTL) between bursts, a `max_tokens: 0` request timed just under that lifetime bridges the gap, or setting `ttl: "1h"` allows fewer such requests. This timer-driven call is known as an interval or scheduled re-warm.